A corporate trainer who teaches new analysts has a short gap between sessions. Earlier he talked through assessment design with an AI and produced a rubric, but he still has no actual assignment to hand out. He is tempted to open a blank chat and start from scratch.

The "Assignment Architecture" exercise is the better next step. It belongs to the lesson "Designing assignments for AI Fluency" in Claude Academy's Teaching AI Fluency course, and its estimated time is 10 minutes. The exercise helps an educator create a comprehensive assignment that develops and assesses AI Fluency. It continues the conversation from Exercise 1 about assessment design, so he should return to that conversation instead of opening a new one. From there he works through two parts: connecting the assignment to his rubric and selecting assignment components.